**Q: I build mostly for Claude Code. I believe plugins there can hold more than MCP servers and skills, things like hooks and commands. Is that right?**

That's right. In Claude Code, plugins can also include LSPs, commands, hooks, and agents, in addition to MCP servers and skills.

Anthropic stated this on September 25, 2026, while describing the plugin bundle path of the Claude directory submission portal. On that path, a developer combines MCP servers and skills, hosts them on GitHub, and submits the repo. The four extra component types (LSPs, commands, hooks, and agents) were described specifically for Claude Code.